`/design` and `/slides` are commands in Claude Desktop for Claude for Government that start a design or a slide deck. In the home screen's message box, type the command, then what you want, and send the message:

```
/design a poster for our team workshop
```

In Claude Desktop 7.37095.0 or later, the commands also work in the message box of an open chat, an open task, or a project's page, which you reach by going to **Projects** and clicking the project's card. You see the command only for each type your administrators turned on. Design and Slides are in beta and require version 6.6395.0 or later.